**Q: I'd love chat bubbles and a bigger serif font for my Claude Code conversations. Is that possible, and will it follow me to the terminal and my phone?**

It's possible in the Desktop app's Code tab only. Write a mod, which is a Claude Code plugin with a manifest, a `hooks.json`, and a code file, and have it call `$.theme.set` with a `style` object. The style gives messages their own bubbles, font, and text size:

```javascript
await $.theme.set({
  style: { Text: { fontFamily: ['serif'], fontSize: 15, lineHeight: 22 } },
})
```

This requires Claude Code v2.1.329 or later in the Code tab, so check the version there first. The style won't follow you elsewhere: the terminal, the VS Code extension, and the mobile app show messages without it.